# Consent and its conditions: three uses of Study Participation Data compared

The Supplemental Anthropic Interviewer Privacy Policy covers participants in Anthropic research studies, surveys, and interviews, including Anthropic Interviewer. For each purpose for which Anthropic processes Study Participation Data (responses, study metadata, associated account data, and participation metadata), it names the legal bases, meaning the grounds that the processing relies on. Consent appears for the purposes below, always with a condition and always beside other bases.

| Purpose | When consent applies | Other legal bases |
|---|---|---|
| Providing, maintaining and facilitating optional services and features that enhance platform functionality and user experience | Where requested at the point of collection | Legitimate interests |
| Service updates, communications, and promotion of Anthropic's Services | Where requested for a specific communication | Contract (where necessary to perform a contract with the participant), legitimate interests |
| Improving the Services and conducting research | Where requested at the point of collection | Scientific research, legitimate interests |

## Reading the rows

The research purpose is listed twice in the policy, once excluding model training and once including it. The three bases are identical in both listings, so the presence of model training does not change the grounds that Anthropic names.

The communications purpose differs from the others in how consent is framed: it attaches to a particular communication and not to the moment of collection. The legitimate interest stated for this purpose is promoting the Services and sending direct marketing that may interest the participant.

For optional features, the policy describes the legitimate interest as shared by Anthropic and its users, namely expanding product features and delivering additional services.